An investment analyst knows one AI agent is not enough for her work. She needs quick, separate opinions on the risks of a deal, and she also has a broad research project on where the firm should expand.

Anthropic's "Building Effective AI Agents" addresses both in its pattern selection guide. Parallel workflows, in which agents run at the same time without handing results to each other, work best when multiple perspectives improve quality, when independent analyses can run simultaneously, when speed matters more than coordination overhead, or when risk assessment requires diverse viewpoints.

Multi-agent systems work best for complex problem-solving requiring diverse expertise, research and analysis projects, dynamic customer interactions spanning multiple systems, and strategic planning and decision support.

The deal review matches the parallel list. The expansion study, being research and strategic planning, matches the multi-agent list.